`webhook-signature` travels on every Claude Managed Agents (beta) webhook request together with two other headers, `webhook-id` and `webhook-timestamp`. Those two behave differently when Anthropic retries a delivery. `webhook-id` equals the top-level `event.id` in the payload and keeps that value on each attempt. `webhook-timestamp` is stamped when the individual attempt is signed, so a retry gets a newly generated one.